`owner/*` entries need special handling when one repository they cover should be removed from a Claude Tag Bundle or made read-only. Replace the entry, for example `acme-labs/*`, with the names of the repositories to keep. The Claude Tag API (beta, Claude Enterprise only) counts this as adding those repositories, and organizations with restricted changes can't add repositories. Afterward, the list no longer covers repositories that Claude's GitHub App reaches later in that GitHub organization.